**Q: After creating an agent in Claude Managed Agents I got back a string like `agent_01HqR2k7vXbZ9mNpL3wYcT8f`. Should I hang on to it?**

Keep it, because that string is the agent's ID and you will reference it every time you start a session. In Claude Managed Agents (beta), an agent is a reusable, versioned configuration that defines a persona and capabilities: the model, system prompt, tools, MCP servers and skills that shape how Claude behaves in a session. You create it one time. Each later session points to the ID, so none of that configuration has to be spelled out again. Versioned agents are also easier to manage when many sessions share them.